Sumble's listing in the Claude marketplace on claude.com makes a claim about time: it says that Sumble turns hours of manual account research into a single query. Sumble is a plugin for researching companies directly from Claude, covering their teams, technologies and people. The comparison between hours of work and one query is the listing's own statement, and it gives no measurement alongside it.